Hand-written stream handling for the Claude API can collect the text and overlook the `signature_delta` event, so build streamed messages with the SDK's helper, which retains it. Storage needs similar care: a thinking block's signature must be kept whole. If the value you send back has been truncated, altered or left empty, the request fails with this 400 `invalid_request_error`:

```text
messages.{i}.content.{j}: Invalid `signature` in `thinking` block
```